**Q: Listing sessions from my database-backed Agent SDK store triggers a `load` for every single session. Can I avoid that?**

Implement the optional `listSessionSummaries` method. When a Claude Agent SDK `SessionStore` (your adapter for mirroring transcripts) leaves it undefined, listing falls back to the store's `listSessions` plus one `load` per session, which is the pattern you are seeing. With the method in place, `listSessions({ sessionStore })` reads metadata for all sessions in a single call. The TypeScript signature is:

```typescript
listSessionSummaries?(projectKey: string): Promise<SessionSummaryEntry[]>;
```

Python names it `list_session_summaries`. Your adapter maintains these summaries inside `append`, the method that receives transcript batches, and builds them with the SDK's exported `foldSessionSummary` helper (`fold_session_summary` in Python).